`tool_use` and `tool_result` are the two blocks that carry a call to a user-defined tool on the Claude API. The `tool_use` block arrives in the API response and holds the tool name and a JSON object of arguments. The application extracts those arguments and runs the operation, which might be a database query, an HTTP call or a file write. It then places the output in a `tool_result` block on the next request.